A museum's audio-guide script writer reaches Claude through Amazon Bedrock. After a dependency bump, it dies on startup at the line that creates the client, before a single exhibit description is requested.

The bump moved the `anthropic` Python SDK from 0.x to 1.x, where the Bedrock clients need an AWS region. If `AnthropicBedrock()` or `AsyncAnthropicBedrock()` finds no region in any source, the constructor raises `ValueError`. Version 0.x handled the same gap by issuing a warning and using `us-east-1`, which explains why the tool used to run.

To fix it, supply the region that the deployment really uses. One way is the constructor argument:

```python
client = AnthropicBedrock(aws_region=region)  # region comes from the app's own settings
```

The client also accepts `AWS_REGION` or `AWS_DEFAULT_REGION` from the environment, or the region configured for the boto3 session or `aws_profile`.